Three commands into testing a Claude agent for a campground-reservation site, the developer has already mistyped a header twice and pasted her key into every line. A few lines of bash at the start of the terminal session end the retyping.

For cURL work with Claude Managed Agents (beta `managed-agents-2026-04-01`), setup has two parts. The API key is exported as `ANTHROPIC_API_KEY`, and a bash array named `HEADERS` collects the `-H` options:

```bash
export ANTHROPIC_API_KEY="your-api-key"

HEADERS=(
  -H "Content-Type: application/json"
  -H "x-api-key: $ANTHROPIC_API_KEY"
  -H "anthropic-version: 2026-10-21"
  -H "anthropic-beta: managed-agents-2026-04-01"
)
```

Every request then expands the array as `"${HEADERS[@]}"`:

```bash
curl -X POST https://api.anthropic.com/v1/sessions \
  "${HEADERS[@]}" \
  -d '{
    "agent": "agent_abc123",
    "environment_id": "env_abc123",
    "async_tools": { "type": "enabled" }
  }'
```

The same expansion serves her calls to `/v1/environments` and `/v1/agents`, so the key and the version strings are each written in a single place.